The doc-extract skill in the Claude for Healthcare plugin carries a caveat about tables that have multiple value columns, such as option A vs option B or in-tier vs out-of-tier. In the extracted text, those columns can interleave line by line. Fragments of adjacent cells alternate, and one cell's text can even land mid-sentence inside a neighboring column. According to the skill, values usually survive, but which column a value belongs to can become ambiguous.